The **Worksheet tasks** line is the part of a social studies teacher plan that names what is printed on each tier's student worksheet. Anthropic's `k12-lesson-differentiation` skill identifies it as the place where plans most often exceed their length budget of about 1,200 rendered words. The most common overrun, according to the skill's social studies reference, is a Worksheet tasks line that restates worksheet content instead of naming it.